Every so often, a daily crossword site publishes a puzzle with half its clues missing. Its generator receives clue data from Claude Sonnet 5.6 piece by piece, and home-made repair code closes any open brackets before saving whatever arrived.

The repair hides a signal that the Claude API already provides. A response that uses structured outputs (`output_config.format`) can end early because of a refusal or the token limit, and the stop reason says why it ended. In a streamed response, the stop reason is in the `message_delta` event, and code should check it before using the output.

The generator should collect the pieces, read the stop reason from `message_delta`, and only then decide whether to parse and publish. On models later than Claude 5.5, a stop reason can also flag the rare response that doesn't match the schema.